A product planner at a finance company sees two separate drains on staff time: colleagues hunting for answers, and incoming paperwork piling up. She wonders whether one tool should cover both. Alter Domus, a private markets fund administrator, built two capabilities with Claude, one for each need. The first is DomusAI, an internal AI assistant for the questions people ask, covering knowledge search, drafting, review, and policy, reconciliation and process questions. The second is a document processing engine for the financial documents that arrive, which classifies each one and extracts the fields the business needs. Anthropic's case study explains that Alter Domus places every product on a single governed platform, which is built on Claude and runs on Amazon Bedrock.